**Q: Can I switch the model for tasks I dispatch without closing agent view?**

Type `/model` in the dispatch input, the field at the bottom of agent view where you describe a new task. In Claude Code v2.1.172, that command began setting a session-scoped dispatch model override.

There's also a launch-time route: `claude agents`, the command that opens agent view, has accepted a `--model` flag since v2.1.142. The `/model` route needs v2.1.172 or later. Agent view is Claude Code's screen for dispatching and watching background sessions, and it is in research preview, so the interface may change.